# Decision Guide: Which Linear Connector Tool Fits the Task?

The Claude marketplace listing for the Linear connector says that it is used to create and update issues, track progress, plan cycles and coordinate development tasks in Linear, and it states the aim as faster, more efficient workflows. Beyond its issue tools, the connector provides tools (named operations) for projects, documents, documentation, teams and users. This guide sorts those tools by what their names indicate.

**Is the task about a project?** Four tools apply. Choose `list_projects` for a listing of projects and `get_project` for one project. A new project calls for `create_project`, and a change to an existing one calls for `update_project`.

**Does the task involve a document?** The choice is between `list_documents` and `get_document`. These are the two document tools that the listing names.

**Is the goal to search documentation?** That job has its own tool, `search_documentation`, which is listed separately from the two document tools.

**Does the question concern a team?** Use `list_teams` for the list or `get_team` for one team.

**Is it about a person?** The user tools follow the same pattern as the team tools, with `list_users` and `get_user`.

Among these subjects, projects are the only one for which the listing names create and update tools. Documents, teams and users each have one list tool and one get tool.